`-p <name>` points the stop command at another Docker Compose project when you remove a Claude Enterprise MCP tunnel. The basic command, run in the install's deployment directory, stops the tunnel client and removes the containers:

```bash
docker compose stop tunnel-client && docker compose down
```

If `docker compose ls -a` lists other projects from this directory, repeat it for each one with the flag after both uses of `docker compose`:

```bash
docker compose -p <name> stop tunnel-client && docker compose -p <name> down
```

Any daily renewal of the install also comes off the host's schedule.